**`CLAUDE_CODE_RESTORE_CONFIG_FROM_BACKUP` in Claude Code**

`CLAUDE_CODE_RESTORE_CONFIG_FROM_BACKUP`, when set to `1`, tells `claude -p` (Claude Code's non-interactive mode) to restore a damaged `~/.claude.json` from a backup and carry on running. The cost is that any changes made since the backup was taken are lost. Claude Code ignores the variable in the `env` block of a settings file, so set it in the shell before launch. It requires Claude Code v2.1.348 or later.

```bash
export CLAUDE_CODE_RESTORE_CONFIG_FROM_BACKUP=1
claude -p
```